The policy-monitor skill of the privacy-legal plugin, in Anthropic's claude-for-legal GitHub repository, has two modes. Sweep mode runs when there is no argument, when `--sweep` is given, or when a schedule triggers it; it scans the outputs folder and diffs all outputs since the last sweep against the current policy. Direct query mode runs when the user describes a proposed new practice, which is diffed against the current policy with suggested updates. The first command below starts a sweep and the second a direct query.

```
/privacy-legal:policy-monitor
/privacy-legal:policy-monitor "We want to start using behavioral data to personalize onboarding emails"
```